**`applies_to_all_workspaces` on `anthropic_federation_rule`**

`applies_to_all_workspaces` is an optional boolean argument of `anthropic_federation_rule` in the public beta Anthropic Terraform provider. When true, it enables the federation rule for every workspace in the organization, including workspaces created later. The read-only `workspace_ids` attribute, which lists the tagged IDs of the workspaces the rule is enabled for, is then ignored at exchange time, though the list may still be non-empty. That list may also be empty for older rules that only carry the legacy `workspace_id` binding.

```terraform
applies_to_all_workspaces = true
```